**Why a debugging task list shrinks partway through**

A user may watch a three-step debugging plan drop its last two steps once the first hypothesis turns up the bug. The remaining checks have become unnecessary, and Claude usually says so explicitly before moving on. Claude updates its plan as results from its actions come in, so the plan it starts with can be revised. Lydia Hallie of the Claude Code team describes this behavior in her July 7, 2026 article on model and effort selection, noting that it shows up in Claude Code as task lists revised mid-run.